**Q: We have `coworkTabEnabled` set to `false` and no `desktopHome` value. From the 4.29 notes, I figured the Unified Claude switch wouldn't turn Cowork on for us. Why did it appear on our v4.4212.0 machines?**

Claude Desktop v4.4212.0 (2026-10-29) made a breaking change to the managed `desktopHome` key. In version 4.29, leaving the key unset led to `standard` only where Cowork was already on. In v4.4212.0, for launches after 12:00 PM PT (20:00 UTC) on November 10, 2026, an unset key read as `standard` even where `coworkTabEnabled` was `false`, so Unified Claude opened with Cowork on.

Two other keys lose their force in that state: `chatTabEnabled` and `chatAdvancedFileAnalysisEnabled` have no effect under `standard`.